**What to check when a Zoom Windows SDK app fails to compile**

When build errors appear, a developer can confirm that `<windows.h>` leads the includes, with `<cstdint>` after it in every header and ahead of all SDK headers. The audio interface `meeting_audio_interface.h` should precede `meeting_participants_ctrl_interface.h`, and raw data delegates need `zoom_sdk_raw_data_def.h`. Every pure virtual method must be implemented, with signatures identical to the interface down to `const`. `WIN32` should be among the preprocessor definitions, and `#if defined(WIN32)` methods need correct handling. These items form the Quick Troubleshooting Checklist of the Zoom plugin's Windows build-errors guide in Anthropic's knowledge-work-plugins repository.